Nadia writes a crossword app and spent the morning testing scripts in one terminal window, exporting variables as she went. Now she wants to bring up the Docker Compose stack for the self-hosted Managed Agents server behind her clue-writing agents, and that window is the closest one.

It is the wrong place for the command. `docker compose up` for this server belongs only in a terminal where none of these are set:

- variables that begin with `ANTHROPIC_`
- variables that begin with `CMA_`
- variables that begin with `SSL_CERT_`
- proxy variables

A clean terminal meets half of the requirement. The command also has to match the way the stack was started. If the original run used `-f` options, Nadia repeats the same ones. If it relied on a `COMPOSE_FILE` value, she uses that same value.